While exporting workspace settings for an audit of config drift, an engineer at a pet-adoption listing service finds two values that nobody on the team remembers entering. Both say `"us"`.

They came from an automatic migration. The organization had once opted out of global routing on Claude Platform to keep inference in the US, and its workspace was given the new equivalent of that opt-out:

- `allowed_inference_geos: ["us"]` limits the workspace to US inference; a request naming another geo returns a 400 error.
- `default_inference_geo: "us"` is the geo used when a request omits `inference_geo`.

Together they preserve the old behavior. Every API request made with keys from that workspace continues to run on US-based infrastructure, with no code change or other action. The engineer can record both values as expected and leave them alone.